**Lecture notes: two levels of events in a Claude Messages API stream**

Six event types make up a streamed reply from the Claude Messages API, and their names sort them into two families. Names beginning with `message_` describe the reply as a whole. Names beginning with `content_block_` describe one content block, meaning one piece of the reply such as a run of text or a `tool_use` block (a tool call).

*Message level.* `message_start` carries the message metadata and fires once, at the beginning. `message_stop` announces that the message is complete and fires once, at the end. `message_delta` holds message-level updates: the `stop_reason` and the usage figures.

*Block level.* `content_block_start` fires when a new text or `tool_use` block begins, and `content_block_stop` fires when a block finishes. `content_block_delta` is the frequent one, because it fires for each token or chunk of content.

Students often confuse the two deltas. A handler that wants words to display listens to `content_block_delta`, which is an incremental content update. A handler that wants to know why generation ended, or how many tokens were used, needs `message_delta`.

In the TypeScript SDK, usage can also be read from the assembled message once the loop has ended:

```typescript
const stream = client.messages.stream({
  model: "claude-opus-5-6",
  max_tokens: 64000,
  messages: [{ role: "user", content: "Hello" }],
});

for await (const event of stream) {
  // Process events...
}

const finalMessage = await stream.finalMessage();
console.log(`Tokens used: ${finalMessage.usage.output_tokens}`);
```

The order is create, iterate, await `finalMessage()`, and then read `usage.output_tokens`.